**Seeing real agent, skill, plugin and MCP server names on Claude Code cost and token metrics**

An administrator reading Claude Code's OpenTelemetry cost and token metrics may want to see which agent, skill, plugin or Model Context Protocol (MCP) server a figure belongs to. Since the 2.1.273 release of September 15, 2026, those metrics could carry the real names of all four. The release tied this to an existing switch whose scope it extended, so the names appeared when the user had set `OTEL_LOG_TOOL_DETAILS=1`.